A word-count column in a poetry-workshop app's moderation view throws an exception on one flagged message, even though the request returned no error.

When Anthropic can't return a flagged message's text, a Safety Cases API message read has `details.content` set to `null`, and `details.model` can be `null` as well. The field `details.content_unavailable_reason.type` explains why: `not_captured` means that no copy was stored, and `stored_copy_unavailable` means that Anthropic can't return the stored copy.

This Python function takes the parsed `details` object:

```python
def unavailable_note(details):
    if details["content"] is not None:
        return None
    reason = details["content_unavailable_reason"]["type"]
    if reason == "not_captured":
        return "No copy was stored."
    if reason == "stored_copy_unavailable":
        return "Anthropic can't return the stored copy."
    return reason
```

For either reason, the developer investigates the message with the app's own logs.